**Q: The Claude GitHub App has access to our repos on GitHub, I double-checked. They're still missing from the Code Review admin panel. What now?**

Try reconnecting your GitHub account in Claude. Go to your connectors at https://claude.ai/customize/connectors/yours, disconnect GitHub, and connect it again. Which repositories the App can access is managed on GitHub's side and not in the connector.

If the repositories still don't appear for Code Review for Claude Code, the GitHub pull request reviewer on Team and Enterprise plans, contact Anthropic's Support team (https://support.claude.com/en/articles/9015913-how-to-get-support). Include both your organization name and your GitHub organization name so that the team can investigate.